Acceptance and verification are separate matters for a `compaction` block in Claude API on-demand compaction (beta `compact-2026-09-04`). Any model supporting the beta accepts the block, with any later `system` or `tools`. The thinking in the kept turns, those following the block, verifies only under three conditions: the model can read that thinking; every compaction request since the thinking was produced ran on a model with preserved thinking; and `system` and `tools` still match the compaction request's. A `defer_loading: true` tool that nothing has referenced is exempt from the last condition.